Three nightly price-comparison runs for a grocery app never created their sessions, and nobody heard about it. The developer ticks the missing notification type the next day and waits for the three earlier failures to show up.

They won't arrive. A Claude Managed Agents webhook event (beta on the Claude API and Claude Platform on AWS, header `managed-agents-2026-04-01`) goes only to endpoints subscribed to its type at the moment it's emitted. No endpoint was subscribed to `deployment_run.failed`, the event for a scheduled run that didn't create a session, so those events were never delivered. Subscribing later doesn't backfill them.

The new subscription covers future runs only. For the past three, fetch the deployment runs through the API to read their error details. At setup time, subscribe to each event type before you need it.